**I'm adding a workspace to a telemetry destination in Python with `workspaces.add(destination_id, workspace_id)`. Is that the right argument order?**

No. In the Anthropic Python SDK the signature is `add(workspace_id, *, destination_id)`: the workspace comes first, and `destination_id` must be a keyword argument. The same holds for `remove`. Only `list` takes `destination_id` positionally.

```python
workspaces = client.organization.telemetry_destinations.workspaces
workspaces.add(workspace_id, destination_id=destination_id)
workspaces.list(destination_id)
workspaces.remove(workspace_id, destination_id=destination_id)
```

`add` sends POST /v1/organizations/telemetry_destinations/{destination_id}/workspaces/{workspace_id} and returns `TelemetryDestinationWorkspace`. `remove` sends DELETE to that path and returns `DeletedTelemetryDestinationWorkspace`. `list(destination_id, **params)` sends GET /v1/organizations/telemetry_destinations/{destination_id}/workspaces and returns the cursor-paginated `SyncPageCursor[TelemetryDestinationWorkspace]`.